After assigning Claude a task in a workspace channel such as one in Slack, a team member is free to turn to something else. Claude continues and speaks up at two points: when it finishes, and when it reaches a decision that calls for the person's input. Any device connected to the workspace works for a check-in or follow-up. Team and Enterprise accounts get this through Claude Tag.